A `for await` loop over a Claude API stream in TypeScript sees every event, so printing the reply means picking out the text first:

```typescript
for await (const event of stream) {
  if (
    event.type === "content_block_delta" &&
    event.delta.type === "text_delta"
  ) {
    process.stdout.write(event.delta.text);
  }
}
```

The Anthropic TypeScript SDK offers a simpler route to the same strings. One listener gets just the delta string, the new piece of text, and the conditions disappear. That listener is registered with `stream.on("text", ...)`:

```typescript
stream.on("text", (delta) => process.stdout.write(delta));
```